**Run the command, then package the answer**

After `client.messages.create` returns, a Python application using the Claude API text editor tool has two jobs for each call in the response: execute it, and wrap the outcome so that Claude can read it. Execution belongs to the developer's own dispatcher, here `handle_editor_tool`. The wrapper is a dictionary with a type, the id of the originating call and the result. Both jobs fit in a loop over `response.content` that acts only on `tool_use` blocks:

```python
for content in response.content:
    if content.type == "tool_use":
        # Run the tool based on command
        result = handle_editor_tool(content)
        # Return result to Claude
        tool_result = {"type": "tool_result", "tool_use_id": content.id, "content": result}
```